**`/commit-push-pr` and the push remote (Claude Code 2.1.206)**

`/commit-push-pr` auto-allows `git push` to `origin`, and Claude Code 2.1.206 (July 9, 2026) widened that to include the repo's configured push remote. The configured push remote means `remote.pushDefault`, or the sole remote when the repository has only one configured. The change added to the allowance for `origin` and did not replace it.